# How to prepare an MCP conversation that can gain a server later

The MCP connector (beta) connects Claude Messages API requests to remote Model Context Protocol (MCP) servers. These steps pin one server's tool list with the Python SDK and `claude-opus-5-6`, then name the beta needed to add another server partway through.

**1. Know how betas are enabled.** Over HTTP, a beta's name goes in the `anthropic-beta` header, with commas between names when there are several. The Python call below lists them in `betas`.

**2. Fetch and pin the tools.** Pinning works with `mcp-client-2026-09-15` or `mcp-client-2026-11-21`. Make one call with a bare toolset, locate the `mcp_tool_listing` block that records the server's tools, and resend with those tools in the toolset.

```python
import anthropic

client = anthropic.Anthropic()
mcp_servers = [{
    "type": "url",
    "url": "https://example-server.modelcontextprotocol.io/sse",
    "name": "example-mcp",
    "authorization_token": "YOUR_TOKEN",
}]
messages = [{"role": "user", "content": "What tools do you have available?"}]

def ask(toolset):
    return client.beta.messages.create(
        model="claude-opus-5-6",
        max_tokens=1024,
        betas=["mcp-client-2026-09-15"],
        mcp_servers=mcp_servers,
        tools=[toolset],
        messages=messages,
    )

toolset = {"type": "mcp_toolset", "mcp_server_name": "example-mcp"}
first = ask(toolset)
listing = next(block for block in first.content if block.type == "mcp_tool_listing")

toolset["tools"] = [
    {"name": tool.name, "description": tool.description, "input_schema": tool.input_schema}
    for tool in listing.tools
]
second = ask(toolset)
```

The first call asks the server for its tools. The second uses the copied entries and returns no listing block.

**3. Turn on mid-conversation additions.** Introducing an MCP server after the conversation has started requires `inline-tools-2026-09-15` on top of the MCP header. In HTTP form the pair reads:

```
anthropic-beta: mcp-client-2026-09-15,inline-tools-2026-09-15
```

In Python, the list becomes `betas=["mcp-client-2026-09-15", "inline-tools-2026-09-15"]`. It still contains only one `mcp-client` name, since the second entry belongs to a different feature.